"Verify no hardcoded credentials" is a step in the enterprise review checklist for Agent Skills, completed before a Skill is deployed. The reviewer inspects the Skill's files for API keys, tokens and passwords. None of these should ever appear in Skill content. The accepted places for a Skill's credentials are environment variables or secure credential stores.